**Q: The agent's status now reads `paused` on our self-hosted Claude Managed Agents server. So nothing connected to it is executing anymore, and I can close the incident?**

Don't close it on that signal alone. The `paused` value of the agent's `status.type` covers only what the server has recorded about the agent's own sessions. It isn't proof that every related process has ended, and some work can continue.

Check which containers or pods are still running. A sandbox, the environment where a session's commands run, can outlast `paused`, for example when its worker lost contact with the server. A pause also can't stop a compromised sandbox. If you find a suspect one still running, you might need to stop it yourself.